Buying a human judgment from inside Claude involves several jobs, and each has its own tool. Pricing a task uses `countersignatory_quote`, creating an order uses `countersignatory_place_order`, and checking on the result uses `countersignatory_get_order`. Market rates come from `countersignatory_spot_index`, while demand for markets not yet live is recorded with `countersignatory_register_interest`. These five make up the tool list of Countersignatory, a Claude marketplace plugin.